The `channel-digest` command of the partner-built Slack plugin in anthropics/knowledge-work-plugins gives Claude a fixed template for presenting its digest of Slack channels:

```
*Channel Digest — <today's date>*

*#channel-1*
- Summary point 1
- Summary point 2

*#channel-2*
- Summary point 1
- Summary point 2

...
```

The top line carries the title and today's date. Each channel then gets its own heading, made of the channel name with a `#` in front and asterisks around it, and that channel's summary points follow as bullets.